An engineer at a small logistics firm, Wen, passes the upstream API's user record straight into her tool's structured result. The vendor's response includes a few fields she never listed when describing the output, and she asks how to keep the result in line with what she declared.

In v2 of the MCP TypeScript SDK, the `outputSchema` a tool advertises disallows extra fields. A raw upstream object with additional keys therefore does not fit it. The mcp-builder skill's SDK v2 guide, in the anthropics/skills repository, advises building `structuredContent` from the schema itself, for example:

```typescript
UserSchema.parse(raw)
```

Here `raw` is the data from the upstream API and `UserSchema` is the Zod schema used as the tool's output shape. The same call also validates the upstream data, so Wen gets a check on the vendor's response along with a result that matches her `outputSchema`.